Putting an instruction in CLAUDE.md doesn't place it in Claude Code's system prompt, since that file's content is sent afterward as a user message. When system-prompt-level placement is what you need, there is a launch-time option. Because it has to be passed as the session starts, it suits scripted and automated runs more than interactive sessions. The flag is `--append-system-prompt`.